**Briefing for on-call teams: the Rootly connector**

*What is it?*
Rootly appears as a connector in the Claude marketplace, at claude.com/marketplace/plugins/rootly-connector. It links AI agents to Rootly, an incident management platform, for three kinds of work: incident management, on-call, and reliability data. The software behind the connector is the Rootly MCP server, which exposes Rootly to agents as a set of named tools.

*Which tools relate to alerts?*
The listing shows eight. Seven follow a creation pattern: `create_alert`, `create_alert_event`, `create_alert_group`, `create_alert_route`, `create_alert_routing_rule`, `create_alert_urgency` and `create_alerts_source`. The eighth is `attach_alert`.

*What is listed for escalation?*
Four tools carry "escalation" in their names. They are `create_escalation_policy`, `create_escalation_level`, `create_escalation_path` and `create_escalation_level_paths`.

*Do any tools concern responders or incidents directly?*
Two listed names do. The tool `check_responder_availability` refers to responders, and `collect_incidents` refers to incidents.

*Does the server offer more than one configuration?*
Yes. The Rootly MCP server supports two tool profiles, full and slim. It also has a read-only mode, which is optional and which the listing describes as being for analytics-focused teams.